**First week on Inference hooks: what do I get told about an uploaded file?**

For Claude Enterprise organizations with **Check files** on (file checks are in beta), Anthropic sends your AI security server a file frame, a request about one upload. Its `file` object has five fields:

| Field | Type |
| --- | --- |
| `file_name` | string |
| `media_type` | string |
| `size_bytes` | integer or null |
| `sensitivity_labels` | object |
| `content` | object |

Both objects appear in every file frame. `sensitivity_labels` tells you what Anthropic found when it looked for labels on the file. `content` carries either the file itself or the reason it wasn't sent, so having a `content` key doesn't mean you have the bytes. Allow for `null` in `size_bytes`.